**MCP tool inputs with a unit or a format**

MCP tool inputs, the values Claude gives a tool on each call, need particular care in their descriptions when they have a unit or a format. A duration could be in minutes or hours. A price could be in dollars or cents. A country could be written as a name (Germany) or as a code (DE). The input's type doesn't say how to pick the value, so its description should state which unit or format the tool expects.